Wind-turbine fault logs get summarized by a Claude-based tool at an energy company. Its developer signs in to portal.anthropic.com expecting to agree to some terms, and instead sees a button with a different label.

That label reports where the company stands. Enterprise Frontier Safeguards (EFS), in beta on Claude Platform, is open only to eligible organizations, and one that Anthropic hasn't approved has to apply before it can get access. In the Verification Portal, the **Enterprise Frontier Safeguards** card showing **Apply** means that the application still has to be made. A card showing **View** means the company has already applied, and the next step is to wait for Anthropic's decision. If neither case explains the missing access, the developer asks the Anthropic account team or contacts Anthropic support.